**Q: How can I tell from Terraform whether an Anthropic federation rule has been retired, and who did it?**

Read the rule with the `anthropic_federation_rule` data source in the Anthropic Terraform provider and look at `archived_at`. If it is set, the rule is archived and rejects token exchange. `archived_by_actor_id` identifies the actor that archived it.

The data source carries similar history for other changes to the rule, which binds an external OIDC identity to Anthropic. `created_at` and `updated_at` record when it was created and last updated, while `created_by_actor_id` and `updated_by_actor_id` record who did so. All three actor fields hold tagged IDs prefixed `user_` or `svac_`. If you search with `find_one_by`, set `include_archived` to true, because it defaults to false.